**A two-stage code review: fast now, thorough later**

A quick check when code comes up for review, with a deeper look afterward, only works if the quick check is accurate. Claude Opus 5 suits this arrangement because its review accuracy holds when the effort parameter (the control over how much the model thinks) is set lower. Each pass catches real bugs at a high rate. When Claude Opus 5 raises extra findings, most are genuine problems and few are false positives.